**Q: To call Claude through Bedrock, I just sign up with Anthropic and grab an API key like usual, right?**

No, those are the steps for Anthropic's direct API, which uses an Anthropic account and API key. Bedrock has a different authentication and setup process. According to the evaluation in the Claude Cookbook's Retrieval Augmented Generation (RAG) guide, published July 2, 2024, using Claude through the Bedrock API requires configuring the AWS CLI (the AWS command-line tool) and installing a Bedrock SDK.

The same mix-up appeared in the guide's recorded run. A generated answer to a Bedrock question described getting an Anthropic account and API key, and the judge model, Claude 3.5 Sonnet, marked it incorrect for missing the AWS-specific components and describing a different access path.